The bash tool and the text editor tool in the Claude API are Anthropic-defined, schema-less tools. A request declares each one with just two identifying fields, `type` and `name`, as in this bash declaration:

```json
{"type": "bash_20250124", "name": "bash"}
```

The shape of the inputs that Claude produces for these tools is built into the model, and a developer cannot modify it. For that reason, the declaration must not include an `input_schema`, the JSON Schema field that describes the inputs of a user-defined tool.